**I thought every Claude Code slash command worked from the phone, but `/resume` doesn't. Is my setup broken?**

Your setup isn't the cause. `/resume` is one of Claude Code's local-only commands, and local-only commands don't work from the Claude mobile app for iOS or Android. This is a known limitation of the mobile client.

Some commands do work from mobile, though their behavior can differ, and the Remote Control limitations in the Claude Code docs list them. Remote Control is the feature that connects the app to a session running on your computer. To reach such a session, start it with `claude remote-control` or run `/remote-control` in an open one, then tap **Code** in the app and pick it from the list.